# Pull request description: clearer failures in the plugin uploader

## Context

Our uploader calls `POST /v1/organizations/plugins/{plugin_id}/versions` in the Plugins API, which is available to Claude Enterprise organizations only. Until now it printed the HTTP status and stopped. This change also reads `error.details.error_code`, the field that the API adds when one status has several causes that need different handling.

## Changes

- **Charset.** The uploader no longer adds a charset to the `Content-Type` header. Uploads and `validate_archive` requests accept UTF-8, ISO-8859-1, US-ASCII, or no charset. Any other charset returns 400 `unsupported_charset`.
- **Sandbox runs.** A 403 with `sandbox_egress_restricted` now stops the job with an explanation. The code means that the request came from a sandbox in which Claude runs code and that the sandbox has restricted network access. The message tells the operator to send the request from outside the sandbox.
- **Encryption key.** `cmek_key_disabled` and `cmek_key_network_blocked` share one branch. Both arrive with status 400, and both mean that the organization's customer-managed encryption key is unavailable.
- **Stored but unavailable.** A 503 with `registration_pending` is now reported separately from other 503 responses. The files were stored, but the plugin's skills could not yet be made available to members, so the log no longer claims that nothing was uploaded.
- **Fallback.** An unrecognized code goes to the handler for its HTTP status. New codes might be added, so the uploader must not crash on one.

## Reviewer focus

Please check the fallback path with a made-up code on a 400 and on a 503, and confirm that each is treated as that status would be.